A developer making a recipe-planning assistant ran a worker, the process that executes an agent's tools, directly on the machine that hosts her self-hosted Claude Managed Agents quickstart stack. It connected fine. After she moved to one container per session and copied over the same settings, the worker in the container could not reach the server.

The copied setting at fault is this one:

```bash
export ANTHROPIC_BASE_URL=http://127.0.0.1:8400
```

That address suits workers running on the quickstart machine itself, but it isn't one that a session's container can reach. The container running `ant beta:worker run` needs `ANTHROPIC_BASE_URL` set to an address at which it can actually reach the server. For workers on another machine, that is the `https` address of the TLS proxy placed in front of the server.